**Preserved thinking and edits to earlier context**

Preserved thinking, on the Claude models that have it, places limits on changing what came earlier in a conversation. Three kinds of change are affected: editing earlier messages, rebuilding the system prompt or the tools, and summarizing earlier turns in place. Each one invalidates every thinking block (the model's thinking within an assistant turn) that comes after the change, and the Claude API request can get a 400 error as a result.